The initiating-coverage report template in Anthropic's anthropics/financial-services repository splits Investment Risks into two groups. Company-specific risks number 3-5 in total, with example titles "Customer Concentration" and "Execution Risk on Product Roadmap". Industry/market risks number 2-4, with example titles "Regulatory Uncertainty" and "Intense Competition". Each risk gets a description of 2-3 sentences. The format given for the first company risk also calls for quantification if possible and for mitigating factors.